The one-page reference card generated by `/ramp --card`, in the legal-clinic plugin of Anthropic's claude-for-legal repository, includes a part on what Claude can help with and what it can't. The skill specifies the content this way: "starting points yes, final work product no, authoritative citations no". The card's readers are law school clinic students, who receive it as part of semester onboarding.